The `low` effort level costs very different amounts of accuracy on different Claude models. On Anthropic's internal defect-search benchmark, with 10 runs per setting, Claude Opus 5.5 scored 34 points lower at `low` than at `medium`, for about a fifth of the cost. Claude Fable 5.2 scored 4.3 points lower at `low` than at `high`, and cost 37% less.